cloudflared is Cloudflare's open-source tunnel connector and one of the two components in the tunnel stack for MCP tunnels on Claude Platform (research preview). The other component is the proxy, and both run inside your network. cloudflared initiates outbound-only connections to the tunnel edge and carries encrypted traffic from Anthropic to your proxy, on its way to your private Model Context Protocol (MCP) servers.